**Does a custom Zoom layout built with the Zoom plugin require the zoom-rest-api skill?**

No, that skill is optional. The Immersive Experiences guide in the Zoom plugin, a partner-built Claude plugin in Anthropic's knowledge-work-plugins repository, lists two needed skills for custom video layouts. The primary one is zoom-apps-sdk, which covers the Layers API, the interface that lets an app take over a meeting's video display. The second is oauth, which handles authentication. In the guide's skill chain, zoom-apps-sdk links to oauth for authorization, and it links to zoom-rest-api only as an optional step for meeting management.